# Briefing: Structure of the Zoom Plugin's Linux Command-Channel Example

**Subject.** The Zoom plugin (`partner-built/zoom-plugin` in `anthropics/knowledge-work-plugins`) contains a C++ example of custom messaging between participants through the Zoom Video SDK command channel on Linux.

**What the SDK does.** Connection needs no separate step, because `joinSession()` connects the channel automatically. The SDK signals readiness with `onCommandChannelConnectResult(true)`. From then on the application sends with `sendCommand` and receives through the `onCommandReceived(sender, command)` callback, until the participant leaves the session and the channel disconnects.

**What the delegate does.** Those callbacks land in `BotDelegate`, a class derived from `IZoomVideoSDKDelegate`. Its constructor builds a `CommandHandler`, the example's helper for sending and receiving, and registers a lambda so that each sender and command string reaches the delegate's private `HandleCommand` method:

```cpp
BotDelegate(IZoomVideoSDK* sdk) {
    m_cmdHandler = new CommandHandler(sdk);

    m_cmdHandler->SetMessageHandler([this](IZoomVideoSDKUser* sender,
                                            const std::string& cmd) {
        HandleCommand(sender, cmd);
    });
}
```

**What worker threads do.** Code running off the main thread, such as an HTTP handler or a polling thread, sends through `CommandHandler::SendToAllFromBackground()`. The method is thread-safe because it uses `g_idle_add()` internally to schedule the send on the GLib main thread. In the sample polling thread, each loop fetches data, passes it along if it is non-empty, and then sleeps for 3 seconds:

```cpp
std::string data = fetchDataFromServer();
if (!data.empty()) {
    cmdHandler->SendToAllFromBackground(data);
}
std::this_thread::sleep_for(std::chrono::seconds(3));
```